**Q: Pilot done in `/claude-api build-eval`. Can its score count as my baseline?**

Only if the pilot covered every input. In the claude-api skill's build-eval workflow, the baseline number comes from a full run of the whole input set against the model you care about. The pilot is the earlier trial run, and what it covered decides the next step. Suppose your set has 40 cases. If the pilot ran all 40 on that model, reuse its results and skip a second run. If it ran only 8 of them, its score is not the baseline, so run the full 40 now and build the report from those results.